**Pull request description: recover Managed Agents events lost between connections**

**Problem.** Our Python worker follows a Claude Managed Agents session over its SSE event stream and simply reopens the stream after a failure. That leaves holes. When the connection drops (we have seen httpx read timeouts and short network outages), the new stream replays nothing and delivers only events emitted after it opened. The missed events can be recovered through `client.beta.sessions.events.list(session_id=session_id)`.

**Change.** All connections, including the first, now go through one generator that merges history with the live stream:

```python
def connect_with_consolidation(client, session_id):
    stream = client.beta.sessions.events.stream(session_id=session_id)

    history = client.beta.sessions.events.list(
        session_id=session_id,
    )

    seen = set()
    for ev in history:
        if not ev.processed_at:
            continue
        seen.add(ev.id)
        yield ev
    for ev in stream:
        if ev.id not in seen:
            seen.add(ev.id)
            yield ev
```

**Notes for reviewers.**

- `seen` holds the ID of every event already yielded. The second loop checks it so that an event present in both the history and the stream comes out once.
- The `continue` sits above `seen.add(ev.id)` on purpose. A history event with no `processed_at` value is still queued, and the stream sends it after processing. If its ID entered `seen` during the first loop, the second loop would reject the streamed copy as a repeat.
- Please keep `stream` assigned before `history`, so the fetch overlaps with an open connection.

**How to verify.** Cut the connection while the agent is working, reconnect through the generator, and confirm that the events from the gap appear, each ID once, with history ahead of live events.